**Three checks for a slash command that calls MCP tools**

For a Claude Code slash command relying on MCP tools, a test run looks at three outcomes. First comes server startup, which is checked only if the MCP server is of the stdio kind. Next, the tool calls have to succeed. Finally, their results must be included in the command's output. The example invocation is `/mcp-command`, and plugin-dev's command-development skill names this case Command + MCP Integration, Scenario 3 of Level 7 in its testing-strategies reference.